# Hosts and Scope of the Zoom REST API

The partner-built Zoom plugin in the GitHub repository anthropics/knowledge-work-plugins includes a reference skill called `build-zoom-rest-api-app`, which covers server-side integrations with Zoom. According to that skill, the Zoom REST API has one base URL, and it doubles as the global default:

```
https://api.zoom.us/v2
```

The skill groups what the API can do into several product areas. Meeting management and webinar operations handle scheduled events. User provisioning automates the user lifecycle of create, update, deactivate and delete. Cloud recordings, along with reports and analytics, give access to recorded files and usage data. Team Chat, Zoom Phone and Zoom Rooms each have their own operations, and AI Companion supplies meeting summaries, transcripts and AI-generated content.

Eight regional hosts exist alongside the global one. Each inserts a two-letter code after `api-` and keeps the `/v2` suffix:

| Region | Base URL |
|---|---|
| Australia | `https://api-au.zoom.us/v2` |
| Canada | `https://api-ca.zoom.us/v2` |
| European Union | `https://api-eu.zoom.us/v2` |
| India | `https://api-in.zoom.us/v2` |
| Saudi Arabia | `https://api-sa.zoom.us/v2` |
| Singapore | `https://api-sg.zoom.us/v2` |
| United Kingdom | `https://api-uk.zoom.us/v2` |
| United States | `https://api-us.zoom.us/v2` |

An application learns a user's region from the OAuth token response, whose `api_url` field indicates it. The skill advises the regional URLs for data residency compliance. It also notes that the global address `https://api.zoom.us` can always be used, whatever value `api_url` holds.